**Numbers, please: how much of bunq's support is automated with Claude?**

Over 80% of all support tickets, according to Anthropic's bunq customer story. The story attributes an 8% improvement in bunq's automated resolution rate to Claude's reasoning, and that improvement brought total automation past the 80% mark. The 8% is the gain credited to Claude, while the 80% figure is the overall share of tickets that are automated. For users of the European neobank, the story says the result is faster, more reliable answers without waiting in queues or navigating complex phone trees.